Felix is designing an admin table for a consulting firm and must choose its columns. He hasn't called the Claude API yet and is guessing what each environment record will contain.

The sample response of List Environments, the beta endpoint `GET /v1/environments`, shows an environment object with ten fields. Here it is with `config` shortened:

```json
{
  "id": "env_011CZkZ9X2dpNyB7HsEFoRfW",
  "archived_at": null,
  "config": {
    "type": "cloud"
  },
  "created_at": "2026-03-15T10:00:00Z",
  "description": "Python environment with data-analysis packages.",
  "metadata": {},
  "name": "python-data-analysis",
  "type": "environment",
  "updated_at": "2026-03-15T10:00:00Z",
  "scope": "organization"
}
```

Felix could use `name`, `description` and `id` for identification, and `created_at`, `updated_at` and `archived_at` for dates. In this sample `archived_at` is `null`, `type` is `"environment"` and `scope` is `"organization"`. These are one example's values, so his table should display whatever each record holds.